`TASK_SPECIFIC_INSTRUCTIONS`, imported from `config.py`, becomes the first user turn in the Python Streamlit app of Anthropic's Claude customer support example. An assistant turn reading "Understood" follows it.

```python
if "messages" not in st.session_state:
    st.session_state.messages = [
        {"role": "user", "content": TASK_SPECIFIC_INSTRUCTIONS},
        {"role": "assistant", "content": "Understood"},
    ]

chatbot = ChatBot(st.session_state)
```

The `if` check seeds the history only when no `messages` entry exists yet. `ChatBot`, the class that wraps the Anthropic SDK, then receives the session state.